A new backend developer tells the support desk, "I gave Claude Code my personal GitHub token this morning, but I'm not sure it took." The support engineer would like to confirm the outcome without asking him to repeat the steps.

The Claude Compliance API records this as `github_token_import`, an activity logged when a user attempts to import a personal GitHub access token for use with Claude Code. The engineer can fetch it from the activity feed:

```http
GET /v1/compliance/activities?activity_types[]=github_token_import
```

The event stands for an attempt, so its presence does not prove success. The `result` field gives the outcome, which is one of imported, rejected, or failed. A report that counts every `github_token_import` event as a working import would overcount; it needs to read `result` for each one.